**Advisor tool call sequence, step by step**

Each call to the advisor tool (beta, Claude API) passes through four stages between the executor (the model doing the task) and the advisor (the stronger model it consults):

1. The executor emits a `server_tool_use` block with `name: "advisor"`.
2. Anthropic runs the advisor server-side, in a separate inference pass, on the executor's transcript.
3. The advice goes back to the executor in an `advisor_tool_result` block.
4. The executor resumes generating, informed by that advice.